An engineering director has three analysts reading through thousands of lines of old payroll programs, and progress is slow. She asks which part of this reading a software tool could take over.

Anthropic's answer, in its article on COBOL modernization, is Claude Code, its agentic coding tool. Anthropic says Claude Code can automate the exploration and analysis phases, which consume most of the effort in modernizing COBOL. It lists four capabilities:

1. Mapping dependencies across thousands of lines of code.
2. Documenting workflows that nobody remembers.
3. Identifying risks that would take human analysts months to surface.
4. Providing teams with the deep insights they need to make informed decisions.

In the approach Anthropic describes, the decisions themselves remain with the director's engineers, who work from that analysis.